**A null effective limit does not mean an uncapped member**

A member can have no limit for one period and still be capped by another, because the Claude API resolves daily, weekly and monthly periods independently. An effective-limit row with a `null` `amount` speaks only for the `period` it reports. Rows of this per-member kind come from `GET /spend_limits/effective`, and a spend limit increase request embeds one under the name `spend_summary`.